A Claude Enterprise admin writing Claude Code managed settings picks a key by the outcome wanted. Stopping `curl` commands or reads of `.env` across the organization means adding `Bash(curl:*)` or `Read(.env)` to `permissions.deny`. A trusted test command such as `Bash(npm run test:*)` belongs in `permissions.allow`. For a command that the user should approve on every run, like `Bash(rm:*)`, the key is `permissions.ask`. Taking `--dangerously-skip-permissions` away from developers calls for the value `"disable"` in `permissions.disableBypassPermissionsMode`.